**Q: Skills, prompts, Projects, subagents, MCP... my head is spinning a bit. What does each one actually give Claude?**

Each supplies something different, and the comparison table in Anthropic's guide "Skills explained" (March 5, 2026) gives one label apiece. Skills, folders of instructions, scripts and resources, provide procedural knowledge. Prompts, the natural-language instructions you type in a conversation, provide moment-to-moment instructions. Projects, workspaces with their own chat histories and knowledge bases, provide background knowledge. Subagents, specialized assistants with their own context windows and tool permissions, provide task delegation. MCP, the Model Context Protocol for connecting to external systems, provides tool connectivity.